A small team makes a farm analytics dashboard and calls Claude through Claude Models on Google Cloud (Anthropic managed). Their workaround for soil datasets is to paste the rows into each prompt. They would prefer to hand over a dataset once, have it analyzed, and collect the resulting charts.

The Files API fits: an upload is stored once and identified afterward by a `file_id`. On Claude Models on Google Cloud (Anthropic managed), it works with two APIs, the Messages API and Managed Agents, and all models are covered in both.

With the Messages API, the team refers to the dataset's `file_id` in a `container_upload` block as input for the code execution tool, which runs Python and Bash in a sandboxed container. Charts created by that tool are downloadable. With Managed Agents, they mount the dataset in the session's sandbox, read-only under `/mnt/session/uploads`.